**Q: Can downstream code count on the printed output always containing both the draft and the deploy outcome? Claude Managed Agents, async tools, Python tutorial client.**

Don't treat it as guaranteed. In this program, an agent on `claude-opus-5-6` is told "Deploy main to staging." and then, while the custom `deploy` tool runs in the background, "While that runs, draft the release note." The messages it prints usually hold the release note draft and the outcome of the deploy, and "usually" is the extent of the promise.

The client doesn't check for either item. It prints whatever text blocks arrive:

```python
case "agent.message":
    for block in event.content:
        if block.type == "text":
            print(block.text)
```

A final `Session idle: end_turn` shows that the turn ended; it doesn't confirm what the messages contained. Managed Agents is in beta under the header `managed-agents-2026-04-01`.